# Briefing: Privacy mode arrives in Claude's Personal Finance

**What happened.** A Claude changelog entry dated December 18, 2026, and labeled Beta, announced that privacy mode was available for Personal Finance. The entry is titled "Privacy mode for Personal Finance is now available" and is filed under the Claude product for the Individual account type. It describes the purpose of the feature in one sentence: "You can now open Personal Finance, in beta, without showing your balances to everyone nearby."

**What the setting covers.** Privacy mode is a setting inside Personal Finance that conceals the user's balances. Its reach has a stated limit, which is that chats are not hidden. Someone who switches it on keeps balances away from the eyes of people close by, while chats remain as visible as they were before.

**Who can get it.** Privacy mode belongs to Personal Finance, so access to it follows access to Personal Finance. As of the December 18, 2026 announcement, Personal Finance is in beta on three plans, Pro, Max, and Ultra, and the beta is offered in the US.

**Points to retain.**

- The announcement date is December 18, 2026, and the feature is aimed at individual accounts.
- Balances are hidden when privacy mode is on, and chats are not.
- Personal Finance, the feature that contains privacy mode, is a beta for Pro, Max, and Ultra subscribers in the US.